A real estate assistant on the Claude API asked for three property lookups in one response. One lookup timed out, so the app returned only two answers, with a short note placed ahead of them. The next request failed with an error containing:

```
tool_use ids were found without tool_result blocks immediately after
```

A `tool_use` block is Claude's request to run a tool, and a `tool_result` block is the application's reply to it. The error has two causes, and this app triggered both. Either some `tool_use` IDs have no `tool_result`, or `tool_result` is not the first content block in the user message.

To fix it, return one `tool_result` for every `tool_use` block in the assistant response, including the lookup that timed out. Then order the user message so that all `tool_result` blocks come before any text.